Marta, a backend developer, opens Claude Desktop on Monday to resume work on her remote build server, and the SSH session won't start. The error card reads `Host key changed`. She suspects a typo in her username.

Her username isn't the issue. A host key is the key that a machine presents when you connect to it over SSH, and these messages mean that Claude Desktop refused it:

* `Host key changed or not trusted` or `Host key changed`
* `<host>’s host key is not trusted` or `<host>’s host key has changed`
* `SSH host key verification failed` or `Host denied (verification failed)`

Marta should check the key before connecting again, by comparing its fingerprint with the machine's own. A rebuilt or reinstalled machine presents a new key, and so does something intercepting the connection. If she has connected before and nothing changed on the machine, she shouldn't connect.